**Q: My Agent SDK agent can run Bash. How do I check a command before it actually executes?**

Use a `PreToolUse` hook. Hooks in the Claude Agent SDK are callbacks that fire at fixed points in the agent loop, and `PreToolUse` is the one that fires before a tool executes. Its two common jobs are validating a tool's inputs and blocking dangerous commands.

The timing makes it the right place for this check, because the call hasn't run yet. If your hook rejects the call, the tool doesn't execute, and Claude receives the rejection message instead. `PostToolUse` would be too late, since it fires only after the tool returns. The Python and TypeScript SDKs both support `PreToolUse`.